**Q: One of our engineers left an RBAC group mid-month. When I filter Claude activity summaries by that group, is membership judged as of today?**

Membership is judged day by day. The `rbac_group_id` filter on the Claude API's Get Activity Summaries endpoint (`GET /v1/organizations/analytics/summaries`) uses time-of-usage attribution: it matches users who held the RBAC (role-based access control) group at any point during each UTC day.

Suppose your engineer was removed from the group partway through September 15 UTC. They match the filter for the earlier days when they were a member, and for September 15 itself, because they held the group for part of that day. From September 16 on, they no longer match. This endpoint requires a Claude Enterprise plan and a `read:analytics` API key.